**Our nightly shell script runs `ant models` commands with `--beta`. We're bumping the CLI to 2.0.0. Will the script need edits?**

Yes. Version 2.0.0 of `ant`, the Claude API's command-line tool, is the first to use API version `2026-10-21`, and its `ant models` commands no longer take `--beta`. To send a beta header, run the same command under `ant beta:models`, written with a colon:

```bash
# Before
ant models list --beta "$BETA"

# After
ant beta:models list --beta "$BETA"
```

The `--beta` flag and its value stay as they were, and only the command group changes. Search the script for every `ant models` line that carries `--beta` and move those lines over.